Someone asks a tutoring app built on the Claude API to explain a long proof. If the app shows nothing until generation finishes, the student looks at an empty panel. If words show up on screen as Claude produces them, reading can begin before the output is complete, and the app can seem significantly more responsive. The Claude API feature behind this early, real-time delivery is called streaming.